**Q: Which state regulators in the reg-feed-watcher catalog have no RSS at all, and is there any workaround for New York?**

As of its May 2026 URL check, the Regulatory Source Catalog in Anthropic's claude-for-legal regulatory-legal plugin marks several as HTML-only with "No public RSS located": the Attorneys General of New York, Illinois, Colorado, Connecticut, Virginia and Massachusetts, and the New York Department of Financial Services (NYDFS). Each of them carries the catalog's warning flag.

For the New York AG there is a partial workaround. The catalog notes that the monthly archive at `ag.ny.gov/press-releases-for-month` is structured enough to scrape. More generally, it advises configuring any state regulator without RSS as "manual" in the reg-feed-watcher skill or setting up web-page change detection.